**When an MCP client drops a cached result that has not expired**

A cached Model Context Protocol (MCP) response can become invalid with time still left on its `ttlMs`, the time-to-live in milliseconds. This happens as soon as the server pushes a notification relevant to that response, and the client SHOULD then fetch the result again without waiting for expiry. For a cached tool list, the triggering message is `notifications/tools/list_changed`. The rule that a notification overrides the remaining TTL belongs to SEP-2549 (created 2026-04-09, status Final, kept as a historical record).